A technical writer named Tomás has three help articles to file: one on creating an account, one on using a reporting feature, and one documenting the API. He is unsure where each belongs.

Anthropic's customer-support plugin, in the knowledge-work-plugins repository, has a `/kb-article` skill for drafting knowledge base articles, and its suggested category structure covers all three cases:

```
Getting Started
├── Account setup
├── First-time configuration
└── Quick start guides

Features & How-tos
├── [Feature area 1]
├── [Feature area 2]
└── [Feature area 3]

Integrations
├── [Integration 1]
├── [Integration 2]
└── API reference
```

The account article goes under Getting Started, in Account setup. The reporting article goes under Features & How-tos, which has one subcategory per feature area. The API documentation goes under Integrations, where the API reference sits beside a subcategory for each integration. The hierarchy is meant to match how customers think.